**Extended thinking on Claude Platform: what it is and where it stands**

Extended thinking is the form of thinking in which the developer names a token budget on every Claude API request. It exists for earlier Claude models. The request carries `thinking.type: "enabled"` together with `budget_tokens`, and Claude reasons against that budget before beginning its answer. The only reason to need it is to get thinking from a model that has no adaptive thinking.

The feature is legacy and deprecated, and adaptive thinking is its recommended replacement. Claude 4.7 and later models do not support it at all: a request to one of them that uses extended thinking is rejected with a 400 error. Five models are listed as supporting it:

- `claude-mythos-preview`
- `claude-haiku-4-5-20251001`
- `claude-opus-4-6`
- `claude-sonnet-4-6`
- `claude-opus-4-5-20251101`

On these models, enabling extended thinking makes Claude think at the opening of each assistant turn. The difficulty of the request does not decide whether thinking happens, so an easy question triggers it just as a hard one does.

The number in `budget_tokens` is a target. Claude may finish thinking far below it, and it does not act as a ceiling. The one hard limit on the request is `max_tokens`.

The rest of the machinery is shared with thinking in general. Thinking blocks, summaries, signatures and billing behave under extended thinking as they do for all thinking on the platform.